Deployment scripts at a car-wash franchise pass most server options as environment variables. A developer searches for the variable that would adjust which models the membership assistant's server knows about, and finds none.

None exists. A self-hosted Claude Managed Agents server ships with a built-in model catalog, and changes to it go in `models.settings`, which can be set only in the YAML settings file. The setting has no default and is a map keyed by model ID. Each entry either changes a model in the catalog or adds one, as this entry does:

```yaml
models:
  settings:
    washbot-model:
      fast_supported: false
```

An entry for a model that is already in the catalog can be short: every field left out keeps its built-in value, so only the fields that change need to appear. The servers need a restart after the edit.